Twenty-four tools make up one listed toolset for working with telemetry from Claude. Notebooks have four of them; metrics have three, as do traces and spans; logs, events, incidents and RUM events have two each. One tool apiece goes to monitors, hosts, services, service dependencies, dashboards and MCP feedback. This toolset belongs to the Datadog connector on Claude's marketplace.